**Refusing a grant from Claude Tag**

A refusal is the answer a connected authorization server gives when it won't issue Claude Tag an access token. Use a standard OAuth 2.0 error response, for example status `400` with this body:

```json
{"error": "invalid_grant"}
```

Any status outside `2xx` is treated as a refusal. Claude reads just the `error` code. It never shows `error_description` to anyone, so record the reason for the refusal in your own server's logs.